**Why does my status line show `--` at startup?**

*When I open Claude Code, my custom status line displays `--` or blanks where numbers should be. Is my JSON parsing broken?*

Probably not. Fields in the JSON that Claude Code sends to your status line script may be `null` until the first API response completes, so an early run can have nothing to display. Handle nulls in the script with a fallback. In jq, `// 0` substitutes zero:

```bash
input=$(cat)
USED=$(echo "$input" | jq -r '.context_window.used_percentage // 0')
echo "ctx: $USED%"
```

If the values are still empty after you have sent multiple messages, the startup explanation no longer applies, and the fix to try is restarting Claude Code.